**Why a Claude Code failure message may differ from the tool's raw output**

The `error` text a `PostToolUseFailure` hook receives is not always a verbatim copy of what the tool printed. Some lines may be written by Claude Code itself, and `Command timed out after 2m 0s` is one example. Long strings are also shortened by cutting from the middle, so part of the output can be missing. The cut point is labeled `... [N characters truncated] ...`.